**Q: Doesn't `--max-turns` ignore what a mod does? My Claude Code mod keeps getting `the run reached its --max-turns limit`.**

It counts the mod's work too. Turns started by your mod's prompts, and turns of the subagents it spawns, count toward `--max-turns` in a `claude -p` run and toward the turn limit in an Agent SDK session. Subagent turns count toward `--max-turns` from Claude Code v2.1.304.

To get more turns, start the run with a higher limit. If you can't change it, have your mod stop making the refused call. The refusal isn't always permanent: if the run takes another prompt from the user or from the SDK application, the turn count resets and the run accepts your mod's calls again.